A developer at a tutoring company keeps a database row for each memory store her team has on Claude Platform. Rows linger after teammates archive or delete a store, and she has been cleaning them up every Friday.

Her database can follow events from the Claude API's webhooks (beta) instead. Three event types report memory store changes: `memory_store.created`, `memory_store.archived` and `memory_store.deleted`. Each arrives as the `data` of a `BetaWebhookEvent` and carries `memory_store_id`, the ID of the memory store that triggered the event, plus `organization_id`, `workspace_id` and `id`.

Her handler inserts a row on `memory_store.created`, flags it on `memory_store.archived` and removes it on `memory_store.deleted`, matching on `data.memory_store_id` each time. She avoids `data.id`, which is deprecated in favor of the field named for the resource. To skip an event she has already processed, she records the top-level `id`, the unique event identifier for idempotency.